**Three minutes, two minutes, two attempts**

Three numbers explain why a co-browsing session between a customer and an agent may close without anyone ending it. Three minutes is how long an agent can wait for the customer before the session ends automatically. Two minutes is the window for reconnecting once the page has been refreshed. Two is the maximum number of reconnection attempts; once both fail, the session is over. These are the timeout rules of the Zoom Cobrowse SDK according to the Zoom plugin's `zoom-cobrowse-sdk` skill in anthropics/knowledge-work-plugins.